A marine biology postdoc comes back from a month of fieldwork in late January 2027, opens the desktop program she used to analyze plankton counts, and cannot sign in. Nothing is wrong with her laptop. Claude Science moved from the standalone Claude Science desktop app into Claude, where it lives at claude.ai/science. Access to the standalone app ended on December 16, 2026, and on January 8, 2027 for Enterprise. Those end dates apply even to people for whom Claude Science in Claude isn't available yet.

She can turn on Claude Science (beta) in Claude and continue there; on Team and Enterprise, her admin may need to allow it first. Her saved app work wasn't deleted, but it doesn't move automatically. She adds it to Claude at claude.ai/move-claude-science.